Thirty slides into generating a sales deck, the user realizes that he uploaded last year's figures. The presentation builder offers no way to cancel, so its developer considers posting the word "STOP" into the chat on the user's behalf.

Claude Managed Agents gives cancellation its own event type. To interrupt an agent while it is running, the application sends `user.interrupt` to the session. A `user.message` has a different job: it carries an ordinary user message, like the original request for a deck or a follow-up about the right figures.

The builder should therefore wire a Cancel control to `user.interrupt` and keep the chat field tied to `user.message`. No second URL is involved, because both events are sent through `POST /v1/sessions/{id}/events`. In the Python SDK, the method for sending events is `client.beta.sessions.events.send`, which takes the session ID and an `events` list.